**Asking for two products in one report**

A developer at a game studio is writing a monthly script for the producers, who want Claude Enterprise costs for chat and for Claude Code together. Her helper function builds URLs by joining multiple values with commas, and she wants to know whether that format suits this job before she reuses it.

The Claude Enterprise Analytics API, which reports engagement, adoption, and cost data for Claude Enterprise organizations, takes list parameters in bracket notation. The parameter name ends in `[]`, and the whole parameter is repeated once for each value. Her two-product filter looks like this:

```
products[]=chat&products[]=claude_code
```

Her helper should therefore emit one `name[]=value` pair for each item and join the pairs with `&`. A third product means a third `products[]=` entry. Other list parameters, such as `group_by[]`, follow the same pattern.